**Why does Claude Code make me log in again every time I rebuild my dev container?**

*I run Claude Code inside a dev container, and every rebuild sends me back to the sign-in prompt. Is something broken?*

Nothing is broken. A dev container throws away its home directory on rebuild by default, and Claude Code keeps its state there, so each rebuild starts you signed out.

That state lives in two places. The `~/.claude` directory holds your authentication token, user settings, and session history. A separate file, `~/.claude.json`, sits outside that directory and holds your account details, personal MCP (Model Context Protocol) servers, and per-project trust. Both disappear with the home directory. To keep them, mount a named volume at `~/.claude` and point `CLAUDE_CONFIG_DIR` at the same path so that `.claude.json` lands inside the volume as well.